The Make plugin for Claude has five tools for Make data stores and five more for the records held inside them, according to its Claude marketplace listing. The data store tools list, get, create, update and delete. The record tools list, create, update, replace and delete:

```
data-stores_list
data-stores_get
data-stores_create
data-stores_update
data-stores_delete
data-store-records_list
data-store-records_create
data-store-records_update
data-store-records_replace
data-store-records_delete
```